**Experienced DBA here. Our self-hosted Claude Managed Agents migration on Kubernetes looks stuck behind a lock. How do I confirm that, and what does killing the blocker cost?**

The migration log confirms it. A migration blocked by another transaction repeats `a migration still waits for {lock}` or `the database ended a migration's wait for {lock}`.

Ending the blocker discards its uncommitted work, so let the transaction finish if you can. When you have to end it, run:

```sql
SELECT pg_terminate_backend(<pid>);
```

Take the `pid` from the log line. If the line has none, find the waiting migration's row in `pg_stat_activity` and get the process ID from `pg_blocking_pids(pid)` on that row. Run `helm upgrade` again only after the migration's Job has either finished or failed.